REFERENCE.md is an example of an additional file placed inside a custom Claude skill's directory, next to the core skill.md file. It holds supplemental and reference information that would be too much for skill.md alone, such as sections that apply only to specific scenarios. Mentioning REFERENCE.md inside skill.md helps Claude decide whether it needs to access that file while executing the skill. Skills are offered on the Free, Pro, Max, Ultra, Team and Enterprise plans and depend on code execution being enabled.